Halfway through signing in to Claude Code via his university lab's gateway, Ravi is called into a meeting. The screen is still asking whether the named account is his. When he returns and confirms, he gets:

```text
Sign-in timed out while waiting for you to continue. Try again.
```

During a Claude apps gateway sign-in, the gateway names the account that signed in, and Claude Code asks for confirmation before it saves the credential. Ravi left that confirmation open past the sign-in's own expiry. The gateway had issued no refresh token that could renew the sign-in, so Claude Code stored nothing when he finally continued, and no credential from this attempt is on his machine.

He should run `/login` again and, this time, confirm the account before the sign-in expires.